To begin an interactive, guided session for building a feature with Anthropic's Feature Development Plugin, a user has two choices. One is to state the feature up front, as in this OAuth example:

```bash
/feature-dev Add user authentication with OAuth
```

The other is to supply no description at all:

```bash
/feature-dev
```

Either way, the whole 7-phase process is walked through with the user, and the entry point is the plugin's `/feature-dev` command.